**Deleting an individual account in Claude for Work, Claude for Enterprise or the Console**

Claude for Work, Claude for Enterprise and the Console are commercial Anthropic products, and an individual account on any of them is deleted through other people. The user who wants their account deleted contacts the account's Primary Owner, its Owner, or the account manager. This route covers one person's account within an organization. Deleting the organization's whole account is a different process, which goes through Anthropic's Support team and must be requested by the Primary Owner.